The Quartr plugin in the Claude marketplace, described as financial data and AI infrastructure for company research, lists four tools named for companies: `search_companies`, `get_company`, `list_companies` and `list_related_companies`. Its list also includes a financial data tool called `get_financials`. These five sit among the 24 tools on Quartr's listing, next to tools for events, documents, watchlists and keywords.